A company already enrolled in Anthropic access programs should tell its Anthropic account team or Anthropic support which ones its organizations use before seeking Enterprise Frontier Safeguards on Claude Models on Google Cloud (Anthropic managed). Certain programs are incompatible with this beta feature, while the Cyber Verification Program works alongside it. An organization without Anthropic's approval starts by applying. Offering the feature to customers takes Anthropic's approval for that purpose; otherwise it is for internal use only.